**We already have prompt caching on. Doesn't that make input trimming pointless, since the repeated tokens are cheap anyway?**

No, trimming still helped in Anthropic's measurements on an earlier Claude model. The test workload was an issue-triage agent working through 20 real bug reports, with screenshots, from a public repository. A second, longer variant of the same job used 2.6 times the tokens.

With prompt caching on, two input-trimming levers cut the cost of both runs further: image resizing, which right-sizes vision inputs, and tool search, which loads tool definitions only when they are needed. Because those results come from an earlier model and one workload, verify the net saving on your own agent, and use cache diagnostics to confirm that the cached prefix survives each change.